Ingrid wanted a script to run each time Claude Code edits or writes a file, across her whole engineering organization. She installed the script on the gateway server and was puzzled that it did nothing for her developers.

The feature is right but the location is wrong. Org-wide `hooks` go in the `code` or `cli` block of a Claude apps gateway managed policy in `gateway.yaml`:

```yaml
hooks:
  PostToolUse:
    - matcher: "Edit|Write"
      hooks:
        - { type: command, command: /usr/local/bin/audit-edit.sh }
```

Hook commands run on developer machines, not on the gateway. The path, here `/usr/local/bin/audit-edit.sh`, must therefore exist on every client operating system that the policy covers. Ingrid distributes the script to each developer's machine at that path. She also warns the team to expect a prompt, because the Claude Code CLI shows a security approval dialog before applying hooks delivered by the gateway.